**Q: Claude finished its first reply in my Claude Code self-hosted session. I read that the runner exits after its work is done, so do I have to relaunch it before I send another message?**

No relaunch is needed. In a self-hosted environment (public beta, Team and Enterprise plans), the runner is the process executing the cloud session on your host, and finishing a turn doesn't end its work. After the first turn, the session remains attached and the runner stays up, so you can send the follow-up right away:

```bash
claude -p "your message" --cloud <session-id>
```

The runner exits by design when it is no longer running any session, for example after you archive or delete the session, and you start it again at that point.